**Tool input schemas from ArkType, Effect Schema, Valibot or Zod**

Developers who write schemas in ArkType, Effect Schema, Valibot, Zod or another library that implements Standard Schema can reuse that library for tool inputs in the Anthropic TypeScript SDK. Check first whether the schema implements `~standard.jsonSchema`. If it doesn't, supply the `jsonSchema` option, just as `betaStandardSchemaOutputFormat` requires. The beta helper for this job is `betaStandardSchemaTool`, imported as follows:

```ts
import { betaStandardSchemaTool } from '@anthropic-ai/sdk/helpers/beta/standard-schema';
```